Every offer letter from a small dental practice has the same signature block and legal clauses, and every job ad opens with the same paragraph about the clinic. The office administrator needs documents for a new hygienist and wants them to match the earlier ones.

The job-post-builder skill in Anthropic's Small Business plugin covers this case. When a user already has a job post, interview guide or offer letter, the skill tells Claude to mirror its section names, ordering and tone. Claude also mirrors the boilerplate the user has established, meaning standing text such as the company description, benefits blurb, how-to-apply language, signature blocks and legal clauses.

The skill's reasoning is that someone who has settled on a format has usually done so for a reason. The plugin does not provide legal or HR advice, so the administrator should review the letter, with a qualified professional where appropriate, before use.